**`allowed_inference_geos`**

`allowed_inference_geos` is a field of a Workspace's `data_residency` configuration in the Claude API, and it sets which inference geo values the Workspace permits. It takes one of two forms. The string `"unrestricted"` allows all geos and is the default when the field is omitted. An array lists specific geos, and its members come from `"global"` and `"us"`. This Create Workspace body (`POST /v1/organizations/workspaces`) uses the array form:

```json
{
  "name": "Workspace Name",
  "data_residency": {
    "allowed_inference_geos": ["global", "us"]
  }
}
```